Five prompts and two models have all failed the same four cases in the test suite for a regular-expression generator on the Claude API. Scores on a public benchmark that the developer borrowed have also stalled. He is ready to conclude that the model is weak at the task.

An eval audit points to the eval first. A case with a 0% pass rate across all variants is more often broken than hard, so he runs each case's reference answer through the grader to see whether even that passes. Wrong ground-truth labels, meaning incorrect expected answers, are the second suspect, because they cap measurable accuracy for reasons that have nothing to do with the model. The benchmark's popularity is no guarantee, since widely used benchmarks routinely carry meaningful label error. Sampling ten cases and independently re-deriving their expected answers tests the labels.